Design and Slides, the design and slide deck features of Claude Desktop on third-party (3P), need no allowed hosts, with two exceptions. The organization's plugin marketplace must be allowed if the organization provides design systems, which are brand and style templates that Claude follows. The video sites must be allowed if users play videos on slides. Design and Slides also work with `disableNonessentialServices` on, but without videos.